**Where does the API key go in the PHP client?**

*New to this. Do I have to paste my key into the constructor when I create the Claude client in PHP?*

You can leave the constructor empty. The standard client in the Anthropic PHP SDK finds its credential on its own:

```php
use Anthropic\Client;

$client = new Client();
```

With no arguments, `Client` reads the `ANTHROPIC_API_KEY` environment variable. It can also use another configured credential, such as a profile created with the `ant auth login` command. So either set `ANTHROPIC_API_KEY` in the environment where your PHP process runs or have such a profile configured, and the two lines above give you a client for the Claude API.